**Q: If an RFQ never mentions packaging or payment, I gather claude-for-manufacturing falls back on our plant's usual terms. True? And is a drawing with no revision handled similarly?**

True, with disclosure. Under the plugin's intake form contract, when a commercial term (`payment`, `freight`, `packaging` or `liability`) is null, the `quote-build` skill quotes against the plant's standard for that term, names the assumption on the exclusions list and keeps the row in the missing register, the form's list of fields never stated.

A missing revision also lets quoting continue. When `revision` is null on a line that has a drawing, `quote-build` quotes only with the revision named as unknown in the assumptions, and the missing-register row is kept.